**Q: Which license header goes on code files in anthropics/claude-code-playground? And what about JSON, which can't hold comments?**

The pre-flight checklist, `_template/PREFLIGHT.md`, requires two lines at the top of every code file in an entry: a `Copyright <year> Anthropic PBC` line and an `SPDX-License-Identifier: Apache-2.0` line. Both are written in that file type's own comment syntax. In a language whose comments start with `#`, with the year filled in for `<year>`, the header is:

```
# Copyright <year> Anthropic PBC
# SPDX-License-Identifier: Apache-2.0
```

If the file begins with a shebang line, the header comes after it. JSON needs nothing, because formats with no comment syntax are exempt from the requirement.